A data engineer runs the Claude Code desktop app on Windows with the session running inside a WSL distribution. After lunch breaks, his long conversations keep getting replaced by summaries, and he would rather they stayed whole. He edited a settings file on the Windows side, and nothing changed.

The behavior is idle compaction, which replaces a long conversation with a summary while you are away. The `idleCompaction` key turns it off for VS Code and desktop app sessions, and its location matters. It goes in `~/.claude/settings.json` on the machine or WSL distribution where the session runs, which for him is the Linux home directory inside WSL:

```json
{
  "idleCompaction": false
}
```

Another Claude Code settings file, such as the project's `.claude/settings.json`, can hold the key as well.